How should a replacement KMS key be identified in an S3 bucket's default encryption setting? For customer-owned storage on Amazon S3 in Enterprise Frontier Safeguards (beta), with IAM roles built by your own tooling, the key first has to satisfy the same requirements that the **Your own tooling** setup places on a bucket's key. Once a qualifying key exists, point the bucket's default encryption at it using the key ARN, then re-register and activate the bucket.